At a veterinary clinic, the front desk uses a helper on the Claude API to draft replies to pet owners. Its system prompt and tool definitions never change, apart from one opening line with the pet's name and today's appointment slot. The bill shows all of it charged in full on every request.

Prompt caching is the Claude Platform feature for a system prompt and tools that repeat across calls. The developer should turn on automatic caching first and consider an explicit breakpoint only afterward.

The opening line also has to move. A breakpoint marks the end of the cached prefix, and dynamic content above it spoils the cache. The pet's name and appointment slot belong in the user turn, which leaves the system prompt and tools identical from one call to the next.